`name` and `description` are two of the four parts of a tool definition, the JSON block that tells Claude about a tool in the Claude Messages API. The `name` is what Claude calls the tool by. The `description` is plain text that the developer writes and Claude reads. Claude decides whether to make a tool call by reading the user's request and each tool's description. The excerpt below shows both parts for a project lookup tool, with the description cut short.

```json
"name": "lookup_project_status",
"description": "Returns current facts about a single Meridian …"
```